**Q: Does Claude just give me a static summary, or can I get an actual model I can edit?**

You get a working Excel financial model. Claude connects to your data sources, pulls what it needs from those research platforms, and builds the investment analysis around the deal parameters you supply, such as entry multiple, exit multiple and growth rate. The formulas stay intact in the file, so your job becomes reviewing the assumptions and editing them directly in Excel. You don't have to start from a blank workbook. Pulling data from research platforms, building the model and formatting it to firm standards can occupy analysts for days when done by hand.